A .NET team maintains a factory floor monitoring app in C#. They want Claude to use the tools of a Model Context Protocol (MCP) server running beside the app, and their lead asks which packages go into the project before anyone writes code.

Two packages are needed, with separate roles. `Anthropic.Mcp` holds the client-side MCP helpers, the functions that convert MCP types into Claude API types; it is its own package. The MCP client that connects to the server comes from the official `ModelContextProtocol` package:

```bash
dotnet add package Anthropic.Mcp
dotnet add package ModelContextProtocol
```

After that, the team creates its client with `ModelContextProtocol` and passes it to `BetaMcp.ListToolsAsync(mcpClient)`, which produces Claude API tools for `client.Beta.Messages.ToolRunner()`, the SDK's tool runner that handles tool execution automatically.